A newsroom's fact-checking agents misbehave after a server upgrade, and the on-call engineer wants the previous release back. She remembers that the token-signing key was replaced after that upgrade.

That history changes the rollback. In self-hosted Claude Managed Agents, agent identity signs tokens naming each agent with a private key, and a rolled-back release starts from its old values files or old Compose directory. Following a key change or a leak, those may still hold or name an earlier key.

If they do, she fixes two things. First, she replaces the earlier key with the key now in use and its files. She also makes `published_key_files` match the settings in use, because the old list can return a leaked key to the published key set.